**My understanding is that Perplexity customized Claude, but thought it was already good before any changes. Is that fair?**

That is a fair reading of what Perplexity infrastructure engineer Aarash Heydari said in Anthropic's customer story. On customization, he said: "We've customized Claude so that we can align these outputs with our ideal vision of how an answer should be presented." He then added: "But even out of the box, the answers from Claude 3 Opus are excellent, and our users are happy with them." The out-of-the-box remark was specifically about Claude 3 Opus, one of the two Claude models that Perplexity's answer engine offered its paid users.